**183 operations, 128 path templates, 19 tags**

Webinars accounts for 53 operations, more than any other tag, in an endpoint inventory totalling 183 operations, 128 path templates and 19 tags (groupings of related operations). Reports comes second with 23 and Cloud Recording third with 17. Devices and Meetings tie at 13 each, and Invitation & Registration has 10. These counts describe the Zoom Meetings API as inventoried in `meetings.md`, a reference file of the partner-built Zoom plugin in Anthropic's anthropics/knowledge-work-plugins repository.